**Where in the Claude Console do I turn on 30-day retention for a workspace? We have Legacy ZDR and need it for Claude Opus 5.6.**

Organizations with legacy zero data retention (Legacy ZDR) follow these steps:

1. Open the Data retention page at `platform.claude.com/data-controls/retention` and select the workspace from the top dropdown.
2. Select **Standard data retention** and click **Save**. Some organizations, such as those approved for Enterprise Frontier Safeguards, see it named **Anthropic managed**.
3. Review and accept the terms in the confirmation dialog. Retention turns on only after you accept.
4. Reload the page and confirm the selection.

Requests from that workspace to Covered Models, the models such as Claude Opus 5.6 with a 30-day retention requirement, then succeed.